These four hosts need outbound HTTPS access when a server, lab machine, or cluster behind a firewall connects to Claude Science (beta) as your own compute:

```
api.anthropic.com
platform.claude.com
claude.ai
downloads.claude.ai
```

Installing packages requires allowing additional sites. If the firewall can't allow the needed sites, connect over SSH instead.